A coding bootcamp student has built a Zoom App with a button, but pressing it changes only her own copy of the app. She needs the few lines that send the change out and the few lines that catch incoming changes.

The SDK messaging pattern in the Zoom plugin's Collaborative Apps guide, from Anthropic's knowledge-work-plugins repository, does this in three steps: connect, send and listen.

```javascript
await zoomSdk.connect();

// Send state change
await zoomSdk.postMessage({
  payload: JSON.stringify({ type: 'vote', option: 'A' })
});

// Receive state changes
zoomSdk.addEventListener('onMessage', (event) => {
  const data = JSON.parse(event.payload);
  applyChange(data);
});
```

The app first awaits `zoomSdk.connect()`. Each state change is turned into a string with `JSON.stringify` and sent as the `payload` of `zoomSdk.postMessage`. The `onMessage` listener reverses that with `JSON.parse(event.payload)` and hands the result to `applyChange`.